A student learning Go is building a small terminal helper. She wants to ask a question and then a follow-up such as "And in one sentence?" without repeating the first question in her code.

A message thread (beta) in the Anthropic Go SDK fits, because it keeps the conversation on the server. She sets the model, token limit and system prompt once in `BetaMessageThreadCreateParams`. Each turn then sends only its new message through `BetaMessageThreadSendParams`.

```go
thread := client.Beta.Messages.NewThread(anthropic.BetaMessageThreadCreateParams{
	Model:     anthropic.ModelClaudeSonnet5_6,
	MaxTokens: 1024,
	System:    []anthropic.BetaTextBlockParam{{Text: "You are a concise assistant."}},
})

first, err := thread.Send(ctx, anthropic.BetaMessageThreadSendParams{
	Messages: []anthropic.BetaMessageParam{anthropic.NewBetaUserMessage(anthropic.NewBetaTextBlock("What is a goroutine?"))},
})
second, err := thread.Send(ctx, anthropic.BetaMessageThreadSendParams{
	Messages: []anthropic.BetaMessageParam{anthropic.NewBetaUserMessage(anthropic.NewBetaTextBlock("And in one sentence?"))},
})
```

The second `Send` holds only the follow-up. The question about goroutines is already part of the thread.